API is the account type that Anthropic lists on its changelog entry about checking a Claude Managed Agents agent against the published security guide. The feature tagged this way is a security check run from Claude Code, which compares the agent's settings with the guide through the command `/claude-api managed-agents-secure`.